**An error message mentions a "Bundle Domain". What is that?**

*New to Claude Tag here. I sent only a list of hosts to create an entry and figured it would be treated as an allow rule.*

"Bundle Domain" is the name that the API reference and error messages use for a domain entry. Adding one through the Claude Tag API (beta, Claude Enterprise organizations only) requires two objects, and you supplied part of just one. `match` selects the requests and holds the hosts. `action` states the outcome: `{"type": "allow"}` makes an allow entry and `{"type": "block"}` makes a block entry.

```json
{
  "match": {"hosts": ["example.com"]},
  "action": {"type": "allow"}
}
```

C# and Go call these fields `Match` and `Action`. In Rust, `match` is named `request_match`.